Cooks standing at the stove ask a recipe app how to rescue a split sauce, then wait while a long reply from the Claude API fills the screen. The founder asks whether paying more could make the text arrive faster.

It can: fast mode is a Claude API lever for faster output, and it costs more. For long visible output, though, it comes second. The first step is to write less, through an output shape (for example, a fix plus a few steps), structured outputs, and no commentary between tool calls. After that come the two routes to faster output: fast mode, or changing the model. An output shape can cut content the cook needs, so quality is checked on the eval. If fast mode is measured, it is reported as a paid option, beside the best result at no more than today's cost.